**`blockReadsOutsideWorkingDirectories` and attached files over SSH**

The Claude Desktop setting `blockReadsOutsideWorkingDirectories` doesn't block the files that a user attaches in an SSH remote session, a session where Claude Code runs on a remote host. Attachments stay readable. Windows hosts are the exception: there, the key keeps both the session's attachments and its plugin files outside the reach of Claude's file tools.